`async_tools` set to `{"type": "enabled"}` on a Claude Managed Agents session create makes the API verify that the models involved support async tools. It examines the agent's model as it stands after any overrides. It also examines the model of every predefined agent that the agent lists, including one that the session never starts. The advisor's model is not part of the check. A model without support leads to a 400 with the error code `async_tools_unsupported`.